**Decision guide: where each eval attempt gets recorded**

A runner that evaluates a Claude API application has to file every attempt somewhere. Two files are involved: `results.jsonl` holds one row per `(case, rep)`, meaning one repetition of one test case, and `errors.jsonl` is a sidecar for attempts that cannot be graded.

| What happened | How to record it |
|---|---|
| No scorable output was produced | `errors.jsonl`, with a failure class: harness/serving error, timeout, or served-model mismatch |
| Output was produced | `results.jsonl`, carrying `stop_reason` |
| Output hit `max_tokens` | `results.jsonl`, carrying `stop_reason` and `status: truncated` |
| The model refused | A graded outcome with its own metric |
| A `schema_enforcement_failed` stop that the app does not recover from | A graded outcome with its own metric, with partial output never passed |

**Why unscorable attempts stay out of `results.jsonl`.** A row there takes up the `(case, rep)` slot, blocks resume, and counts a plumbing problem as a model failure.

**Why truncated rows are marked.** The `status: truncated` value lets a clipped answer be counted and displayed while keeping it from being averaged in as a wrong answer.

**Why refusals are not errors.** A refusal is a result that gets graded. It needs a separate metric because a zero caused by refusing and a zero caused by lacking the capability mean different things, and adding them together hides which one occurred.

**Why an unrecovered schema stop follows the refusal rule.** When the application does not recover from a `schema_enforcement_failed` stop, the runner handles it as it handles a refusal, tracking it under a dedicated metric. Whatever partial output came back must not receive a passing grade.